An accounting script cannot do much with a block of text that reads "Invoice #12345, Customer: Acme Corp, Total: $500.00". It needs the invoice number, the customer and the total as fields it can address one at a time. On Claude Platform, the developer gets that result by attaching a JSON schema to the request, so that the reply from a supported model such as `claude-opus-5-6` conforms to the schema. This stable capability goes by the name structured outputs.